Diego is writing a Claude Code mod that asks a yes-or-no question and must wait for the answer. People take their time, though, and his hook code can't run for long.

The README of Anthropic's Blast Radius mod describes the same problem. It states that a hook has a 10-second budget for its own code, far too short to wait for a person, but that time spent inside a `$` call doesn't count against that budget. Blast Radius uses this to hold a risky command: it runs a loop that waits on a short sleep made through a `$` call.

```js
$.process.run(["sleep", "0.25"])
```

The loop repeats until a button's `onPress` sets the decision, Proceed or Cancel. In a live test made before the mod's review fixes, `rm -rf build` was held this way for more than 30 seconds.